Granting an MCP tunnel access to a non-private upstream address takes two decisions. First, confirm that the address is legitimate and choose the narrowest CIDR covering it. Second, work out which RFC1918 private ranges your remaining upstream MCP servers sit in, because the proxy's default is replaced once you supply a list. Both go into `upstream.allowed_ips` in `config/mcp-proxy.yaml`. MCP tunnels on Claude Platform are in research preview. In this example the other servers all use `10.0.0.0/8`:

```yaml
upstream:
  allowed_ips:
    - <narrowest-covering-cidr>
    - 10.0.0.0/8
```